An engineer adding web browsing to a sales research product already has a helper function that decorates every tool definition. It stamps on a name, turns on strict mode and attaches sample inputs. After the browsing entry passes through the helper, requests start failing.

The browser use tool on the Claude API is a client toolset: one Anthropic-defined entry that supplies many member tools, which the application runs. Several options aren't supported on client toolsets, and sending them returns an `invalid_request_error`. The `browser_toolset_20260801` entry rejects all of these:

- a `name`
- `strict: true`
- `input_examples`
- `defer_loading` set on the entry itself
- a code execution caller in `allowed_callers`

The fix is to bypass the helper for this entry and place the plain version in `tools`:

```json
{ "type": "browser_toolset_20260801" }
```

That single entry gives Claude 27 member tools by default.